Multiagent orchestration in Claude Managed Agents, the feature that lets one agent coordinate with others inside a single session, has beta status. Its beta header is `managed-agents-2026-04-01`. Four platforms offer it, all at the beta level: the Claude API, Amazon Bedrock, Claude Platform on AWS, and Claude Models on Google Cloud (Anthropic managed). Amazon Bedrock carries a restriction, since the agent's `multiagent` block there takes only the `coordinator` type.